Seeing which subagents were live in Claude Code got easier in April 2026. On April 8, release 2.1.97 marked each agent type that had live instances with `● N running`. A day later, release 2.1.98 listed the live subagents in a Running tab and added Run agent and View running instance actions to a Library tab. All of this appeared in the `/agents` command.